**Reading inherited Python code for a self-hosted Claude Managed Agents environment. It calls `client.beta.environments.work.worker(...)`. What type comes back? I want to annotate it.**

An `EnvironmentWorker` comes back. `client.beta.environments.work.worker(...)` is a factory, a method that builds and returns an object, and what it returns is the same self-hosted worker class you can import yourself. For the annotation in Python:

```python
from anthropic.lib.environments import EnvironmentWorker

worker: EnvironmentWorker = client.beta.environments.work.worker(...)
```

While reading that code you may meet its neighbors under the same namespace. Managed Agents (beta) also exposes the client methods `environments.work.poller`, `environments.work.stats` and `environments.work.stop`, which sit alongside the factory.